**A delete keeps returning 409. Is my delete order the problem?**

*My script removes a parent resource first and plans to tidy up whatever was attached to it afterwards.*

Order could well be the cause. In the Claude Compliance API, 409 Conflict means the request clashes with the resource's current state, and detaching child resources is one example of how such a conflict gets resolved. If children are still attached when you delete, detach them first and then retry.

The general rule covers deletes and any other request that returns 409: do not retry it as it stands. Resolve the conflict in the resource's state, and send the request again only after that.